Rafael wrote a script that gathers each of Claude's replies piece by piece in his terminal. When he moved it to a nightly `claude -p` job, it was called just once per reply, and he suspected that text was going missing.

Nothing is lost. His script is a Claude Code `MessageDisplay` hook, which in interactive sessions runs once per batch of newly completed lines. In non-interactive runs, including Agent SDK queries and `claude -p`, it runs once per assistant message, after the message completes. That single call has `index` set to `0`, `final` set to `true`, and the entire message in `delta`:

```json
"index": 0,
"final": true,
"delta": "Here is the plan:\n"
```

A hook that collects `delta` text for each message receives the same total text in both modes, so Rafael's one script can serve both.